Checking webhook payloads as they arrive and changing the API endpoint are configured on different hosts in self-hosted Claude Managed Agents (beta), and you do the configuring in both cases. Swapping out the default endpoint is optional; to do it, define `ANTHROPIC_BASE_URL` on the worker host. Payload verification happens on the host that handles webhooks, which needs `ANTHROPIC_WEBHOOK_SIGNING_KEY`.